The **In files where you've opened Claude** setting in Claude for M365, which decides whether a file with no auto-open value yet is marked to open the Claude task pane automatically, is saved in local storage with the add-in's other settings. It therefore applies only in the storage that the add-in is using and does not follow the user to another device or browser. It can even differ between Office apps on a single device: on macOS each Office app has its own storage, and on Windows two Office apps can have separate storage.